Anthropic's guide "How to create Skills," dated November 19, 2025, includes advice on appropriate file sizes for skills, the custom instructions for Claude that are written in a SKILL.md file. It tells authors to avoid bloating the context window, the material Claude has loaded for a conversation, with unnecessary content. The test it offers is to consider, for each piece of information, whether it needs to be loaded every time or only conditionally.